**Messages sent, yet the session stays paused**

If a session in Claude Managed Agents (beta) went idle over spending and further events don't get the agent moving, that is expected behavior: nothing you send as an event lifts a budget pause. The fix is on the budget itself. Remove it, or change it to an amount greater than the consumed list cost, and the work it held continues without any extra prompt. You can recognize this pause by a `session.status_idle` event whose `stop_reason.type` equals `budget_reached`.